**Getting a second, different test case**

To aim for variety across synthetic test cases, the Claude Cookbook's Python notebook on synthetic test data feeds earlier results into the next request. Every generated set of variable values is kept, and the following generation receives what has been collected as an existing example. This is meant to yield something interestingly different; it is an intention rather than a promise. The collection is the `USER_EXAMPLES` list, which grows by appending the `extracted_variables` dictionary and is then passed to the helper `get_test_data` without being reset.

```python
USER_EXAMPLES.append(extracted_variables)
result = get_test_data(prompt_template, USER_EXAMPLES, planning_text)
```